**First project with the code execution tool! Claude's reply says it wrote a text file with the results. How does that end up on my machine in Python?**

It takes two steps: find the file's ID, then download it through the Files API. The Messages response that created the file includes a `bash_code_execution_tool_result` content block, and the generated file's `file_id` appears there. Files created by skills are downloaded the same way. Pass the ID to the Python SDK's download method and write the result to disk:

```python
file_content = client.files.download(file_id)

file_content.write_to_file("downloaded_file.txt")
```

This works because generated files are marked `"downloadable": true` in their metadata. The same call on a file you uploaded returns a 400 error.